Players at a board-game café read rule explanations from a Claude agent on a tabletop console. After the console reconnects, it should carry on showing the agent's new words and nothing it showed earlier.

In the Java reconnect loop for Claude Managed Agents, printing comes after the duplicate check. `seenEventIds` is a `HashSet<String>` filled with ids from the session's history, and `stream` is the result of the beta call `streamStreaming(session.id())`. An event that passes the check and matches `isAgentMessage()` has its content blocks walked:

```java
for (var event : stream) { // needs Java SDK 3.3.0+
    Optional<Map<String, JsonValue>> obj = event._json().orElseThrow().asObject();
    if (!seenEventIds.add(obj.orElseThrow().get("id").asStringOrThrow())) continue;
    if (event.isAgentMessage()) {
        event.asAgentMessage().content().forEach(block ->
            block.text().ifPresent(textBlock -> System.out.print(textBlock.text())));
    }
}
```

Because of `ifPresent`, a block is printed only when it holds text.